A company that keeps its HR records in Justworks can reach them without leaving Claude. Once the Justworks account is connected, company data, employee data, payroll data and time data become accessible inside Claude. The Claude marketplace listing that provides this connection is called the Justworks Official MCP Server, and its page on claude.com carries an "Add to Claude" link.